A structured outputs request written for Claude Haiku 4.5 or Claude Sonnet 4.5 may fail with a 400 error once its model becomes Claude Sonnet 5.6. One cause is the deprecated `output_format` parameter sent with no `structured-outputs-2025-11-13` beta header. Take the value that parameter held and place it in the current field. That field is `OutputConfig.Format` in the C# and Go SDKs, `outputConfig.format` in Java and PHP, `output_config.format_` in Ruby, and `output_config.format` otherwise.